Sofia rewrote her prompt, added two helpers and dropped a set of tools all in one go. Her agent's answers got worse, and the product manager now has no idea which edit did the damage.

Anthropic's Agent SDK workshop (`anthropics/agent-sdk-workshop`) recommends a cycle for its breakouts, the exercises where you assemble an agent from pre-built tools and sub-agents:

1. Understand the scenario and the mock data.
2. Run with the starting config to see the baseline.
3. Change one thing in `config.py`: add a sub-agent, tweak the prompt or remove a tool category.
4. Re-run with `./workshop breakout <name>` and ask whether the result got better or worse.
5. Repeat.

Most of the time should go to steps 3 and 4. With one change per run, Sofia can tie each difference in output to a single edit.